Even with structured outputs, the Claude Platform feature that makes responses follow a developer's schema, a match is not certain in every response. In rare cases the output might not fit the schema. On models later than Claude 5.5, a stop reason can tell the application when that has happened. Claude 5.5 and earlier models have their own, separate structured outputs guidance.